**Worked example: two coworkers and one Claude Enterprise domain claim**

An admin claims a company's email domain for Claude Enterprise, so all personal Claude accounts on that domain will close. The organization has not turned on HIPAA readiness or customer-managed encryption keys (CMEK), either of which would remove the "Bring what you can" option.

Priya has a personal Claude Pro account on her work email and also has a seat in the company's Enterprise organization. She sees the banner "Choose what happens to your personal data" and clicks "See options." Holding both accounts doesn't block her, and she selects "Bring what you can." She reviews the list of what will and won't move, saves her custom skills because they stay behind, and confirms. The data that can move joins the organization's workspace. Some of her personal settings differ from the organization's, and in those cases the organization's settings take effect. Her personal account closes, and the move is permanent.

Marcus has a personal Claude Max account on the same domain, but he was never set up in the company's identity provider (IdP), which backs its single sign-on. Left that way, he would be unable to sign in to the Enterprise workspace once migration happened. He writes to the IT admin well ahead of the deadline and asks to be added to the IdP. He also asks for a seat, which he needs in order to bring his own data over.